An infrastructure administrator is estimating next quarter's work. He has read that Model Context Protocol (MCP) clients may now look for sign-in details at a fixed address on each server, and he assumes this means inventing and deploying a brand-new endpoint across his fleet.

The address was not new. SEP-985, an MCP proposal created on 2025-07-16 that reached Final status, added a fallback in which clients request `/.well-known/oauth-protected-resource` to get protected resource metadata (the document carrying the authorization server URL) when a 401 response has no `WWW-Authenticate` header or no `resource_metadata` parameter. According to the proposal, MCP already defined that `.well-known` metadata path as a MUST-support location. Reusing a path that was already mandatory was part of why SEP-985 called itself fully backward-compatible.

SEP-985 does not reflect protocol changes made after finalization, so his estimate should also be checked against the current MCP specification.